**Q: Claude Agent SDK on Amazon Bedrock: what's the code for a 1-hour prompt cache?**

Set two environment variables in the options and pass them to `query()`. In Python:

```python
import asyncio
from claude_agent_sdk import ClaudeAgentOptions, query

async def main():
    options = ClaudeAgentOptions(
        env={"CLAUDE_CODE_USE_BEDROCK": "1", "ENABLE_PROMPT_CACHING_1H": "1"},
    )
    async for message in query(prompt="Summarize this project", options=options):
        print(message)

asyncio.run(main())
```

In TypeScript:

```typescript
import { query } from "@anthropic-ai/claude-agent-sdk";

const options = {
  env: {
    ...process.env,
    CLAUDE_CODE_USE_BEDROCK: "1",
    ENABLE_PROMPT_CACHING_1H: "1",
  },
};

for await (const message of query({ prompt: "Summarize this project", options })) {
  console.log(message);
}
```

Setting `CLAUDE_CODE_USE_BEDROCK` requires working AWS credentials for Amazon Bedrock, and the query fails without them. On Bedrock, your own turns otherwise default to a 5-minute cache lifetime. One-hour writes cost more than 5-minute writes, in exchange for more cache reads.